**The AI-native SDLC playbook on a dedicated intent repo**

The AI-native SDLC playbook is Anthropic's blueprint for an enterprise software development lifecycle in which each stage (plan, design, build, test, deploy, maintain) is fully enabled by AI. It suggests a dedicated intent repo only when intent spans many repos. Anthropic's follow-up article, "The path to an AI-native SDLC" (December 17, 2026), cites this condition when discussing changes that span several services and teams. In that article, intent is written down at the plan stage in an `intent.md` file.